Replies to hard tickets keep running late, and a customer success lead wants to understand why, given that everyone on staff already uses AI on their own. Firecrawl's experience offers one explanation. Before the startup adopted Claude Tag, Anthropic's agent for team channels, most of its AI work sat in sessions only one person could see, and Anthropic's case study says support felt that cost most. One customer question can need code knowledge, account context and product history, which often pulls several people in. Each time, an engineer had to stop and reconstruct the problem before work on an answer could start. Support's own requests for better internal tools added one more handoff before a customer got an answer.